**When images or large tool outputs overflow the message buffer (Claude Agent SDK, Python)**

An agent that reads an image or receives a large tool output can end up with a JSON message too big for the SDK's buffer. Raising the limit solves the problem: pass a larger value, for example `max_buffer_size=10 * 1024 * 1024` for 10MB, when constructing `ClaudeAgentOptions`. With the limit left at its 1MB default, this overflow in the Claude Agent SDK for Python is recognizable by the text "Fatal error in message reader: Failed to decode JSON: JSON message exceeded maximum buffer size of 1048576 bytes".